**Agent missing after creating the `agents` folder mid-session**

You create an `agents` directory during a running Claude Code session, add a subagent markdown file to it, and the agent doesn't show up. Although Claude Code usually detects new agent files within seconds, a directory made partway through a session is an exception on older releases, and restarting the session loads the file. This restart requirement applies to versions earlier than Claude Code v2.1.329.